Telling an agent what "done" looks like is an event-level action in Claude Managed Agents (beta). A common slip is to pass `outcome`, `rubric` or `description` directly as fields when calling `sessions.create()`, where they do not belong. The description and rubric ride inside an event, either sent after the session exists or included in `initial_events` to save a round trip. In both cases the goal, known as an outcome, arrives as `user.define_outcome`.